Prepaid credits qualify, invoiced billing qualifies, and a cloud marketplace arrangement doesn't. That split describes which developer organizations may pass the cost of Claude usage in their product on to customers' own Claude organizations. A startup that tops up credits with Anthropic meets the requirement, while a company whose Claude API charges come through a cloud marketplace does not. The feature gated by this rule is Linked billing, which is in beta on the Claude API.